**Self-check: judging results in a Claude cost-reduction search**

Each statement concerns an eval-driven effort to make a Claude-powered app cheaper without losing quality. Decide whether it is true or false before reading the answer.

**1. "If the ten hardest eval cases still pass after effort is lowered, the cut is safe."**
False. Individual cases are never sufficient evidence for an effort cut. The decision calls for aggregate non-inferiority, which means the lower setting's overall results, gathered across multiple runs, are no worse than the current setting's.

**2. "Reducing effort breaks a stable subset of cases that can be listed once and fixed."**
False. The set of failing cases shifts from one run to the next. The reason is captured in the phrase "shallower thinking fails wherever the margin is thin": any case that sits near the edge can fail, and a different one may fail next time.

**3. "A case that failed in one low-effort run and passed in the next is consistent with how lowered effort behaves."**
True. Moving failures are the expected signature, and they are the reason several runs must be aggregated.

**4. "When the joint confirm fails, its results are a good starting point for picking a new candidate."**
False. The joint confirm is the closing run that checks the chosen configuration against its gates, the pass/fail criteria. After a failure, the search is not reopened on the confirm data.

**5. "A failed joint confirm still leaves something to deliver."**
True. The deliverable is an honest report of the best gated configuration.